Two config files for a legal-research summarizer spell the same setting differently. One has a plain word and the other wraps that word in a small object. The developer merging them assumes one must be a bug and starts writing a converter.

Both spellings are valid, so the converter isn't needed. In Claude Managed Agents (beta), the `effort` field of an agent's `model` config object accepts a level string or an object of the form `{type: "<level>"}`:

```python
model={"id": "claude-opus-5-6", "effort": "high"}
model={"id": "claude-opus-5-6", "effort": {"type": "high"}}
```

The levels are `low`, `medium`, `high`, `xhigh` and `max`. A validator in the merge script should check against those five words. `effort` sits beside `id` inside the object, so an agent defined with a bare model string needs the object form to set it.